`max_retries=2` is the default that governs automatic retries in the Anthropic SDKs. When the Claude API answers with a 429 or a 5xx error, such as a 500 `api_error` or a 529 `overloaded_error`, the SDK retries by itself using exponential backoff, meaning that the wait grows between attempts. These retries do not clear a 429 caused by the usage tier's monthly spend cap, which fails until access resumes.